**How does the email-agent demo's smart detector arrive at its urgency number? I'd like to know the weights before adapting it.**

In the email-agent demo (anthropics/claude-agent-sdk-demos), the TypeScript listener `smart-urgent-detector.ts` scores incoming mail with a helper, `calculateUrgency(email)`, which starts at zero and adds points from four kinds of signal:

- In the lowercased subject, "critical" adds 4, "urgent" and "asap" add 3 each, and "important" and "deadline" add 2 each.
- In the lowercased body, "immediately" and "by end of day" add 2 each, while "urgent" and "deadline" add 1 each.
- A sender containing `ceo@` adds 3, and one containing `boss@` adds 2.
- Mail sent less than an hour ago adds 1.

The total is then capped at 10:

```typescript
return Math.min(score, 10);
```

For example, "critical" in the subject from a `boss@` address scores 6 before other signals.